**Q: Migration checklist: which settings clash with calls from code?**

Moving an existing agent over so that Claude calls tools from its container. Which request options should I audit?

**A:** Check three. Programmatic tool calling on the Claude API, which needs code execution tool version `code_execution_20260120` or later, has these feature incompatibilities:

- **Structured outputs:** a tool defined with `strict: true` is not supported for programmatic calling.
- **Parallel tool use:** setting `disable_parallel_tool_use: true` is not supported with it.
- **Tool choice:** `tool_choice` cannot force Claude to call one particular tool programmatically.

The third can surface as an HTTP 400 `invalid_request_error`, returned when `tool_choice` names a tool whose `allowed_callers` list lacks `"direct"`. Confirm your model as well: Claude Haiku 4.5 accepts the tool version but doesn't support programmatic calling.